Write out the entire header value, scheme and all, when you store an API key that Claude should send in an HTTP header from Slack. If the service expects `Bearer` before the key, that word is part of `value`. In the Claude Tag API (a beta that only Claude Enterprise organizations can use), this is a `bearer` Bundle credential, added in Python by passing the Bundle's `capp_` ID to `create`:

```python
import os
import anthropic

client = anthropic.Anthropic()
secret = os.environ["BILLING_API_KEY"]

auth = {
    "type": "bearer",
    "headers": [{"name": "Authorization", "value": f"Bearer {secret}"}],
}

client.beta.organization.claude_tag.bundles.credentials.create(
    "capp_011CZkZjLP1cWxj5EtMmdgbq",
    display_name="Billing API",
    allowed_hosts=["billing.example.com"],
    auth=auth,
)
```